At least five days of comment must pass before the Core Maintainers of the Model Context Protocol (MCP), the group that steers the project, vote on a change to its governance structure, and their vote has to be recorded. A spoken suggestion or a general idea does not qualify. The change needs a written submission that explains its rationale clearly and supplies the specific wording that alters the current provisions. These conditions define a valid MCP governance amendment proposal, which only a Lead Maintainer can bring.